A freelance web designer pays for Claude Max and uses Claude Code with that account. In the Anthropic Privacy Center she read an article on the personal data processed by computer use, and she began copying its statements on screenshots and training into her notes as if they described her plan.

That article is written for other products. Computer use is a beta feature that lets developers direct Claude to read a screen, move a cursor, click and type. The Privacy Center's description of the data it processes concerns commercial products such as Claude for Work and the Anthropic API.

Claude Free, Pro and Max are consumer products and are covered separately, including when accounts on those plans use Claude Code. For her Max account, she should read the consumer product information instead.